Claude 5.5 and earlier is the model group that structured outputs treats separately from later models. It consists of Claude Mythos Preview plus every model whose version number is 5.5 or lower, Claude Haiku 5.5 and Claude Fable 5.2 being two examples. One difference concerns streaming: schema-constrained output from this group arrives in smaller pieces than it does from later models. Others involve stop reasons, enum capitalization, optional properties, schema rules and complexity limits.